Nearly every turn in a test run arrives with reasoning ahead of the reply, although adaptive thinking lets Claude determine per request whether to think. On the Claude API, one documented combination accounts for such a run. The effort level, which governs token spending on the response, is `high` or higher, and the model is Claude Fable 5.2 (`claude-fable-5-2`), which thinks before almost every reply at those levels.